Farm managers ask a fertilizer-planning agent, built on the Claude API, how much to spread on a field. Each eval case makes the agent fetch the soil report, compute a rate, and return it in a fixed JSON layout. A new prompt drops the score by eight points, and every failed case shows the same 0.

A case that needs retrieval, reasoning and formatting together scores 0 whenever any one of them breaks. The wrong report, a bad calculation and a misnamed field all look identical in the results. Such cases are fine when the team only wants a headline number.

Learning why the two prompts differ takes one capability per case. The developer writes cases that check only whether the right report was fetched, cases that supply the report and check the rate, and cases that check only the layout.